Quotas, models and audit events each have a matching tool name in one Claude marketplace plugin for financial-services decisions. Getting quotas is `ai__get_quotas`, listing models is `ai__list_models`, and listing events is `audit__list_events`, with the prefix before the double underscore marking the area as `ai` or `audit`. The plugin that carries all three is the Taktile connector for Claude.